**Q: I'm new to this plugin. My understanding is that the estate and tax brief comes out as a markdown file, and I only get Word or PDF if I ask. Right?**

Yes, that's correct. In the estate-and-tax-brief skill of Anthropic's Claude for Financial Advisors plugin, markdown is the first-pass deliverable. After the file is written, Claude is told to ask whether you would like it converted to .docx or .pdf, and to create neither one unless you ask for it. The skill gives speed as the reason: it calls .docx and .pdf the heavy formats, says they are materially slower, and has them produced only on request.